**Thinking types `"between_tools"` and `"disabled"` in a tool loop**

`"between_tools"` is a Claude API thinking type that produces no reasoning before the first tool call and no reasoning after a tool result. It does return progress updates, and these come back with text. `"disabled"` is another thinking type, under which no thinking appears at either of those two points. Both differ from adaptive thinking, which reasons before the first call or after a result when the situation calls for it.